A C# reporting service at a hospitality staffing group counts the channels where Claude is present, office by office. The total is always one short: `#shift-swaps`, which every office shares, never turns up.

The offices' workspaces form a Slack Enterprise Grid, and the Claude Tag API (beta, Claude Enterprise organizations only) can store a channel shared with a whole Grid under the Grid's own Slack ID instead of a workspace's ID. That ID is the Slack org ID, which starts with `E`.

The service needs one more List Slack Channels call, passing the Grid's ID as `slack_workspace_id`, which is `SlackWorkspaceID` in C# and Go, `slackWorkspaceId` in Java and `slackWorkspaceID` in PHP. On the returned channel, the org ID appears as `slack.workspace_id`: `Slack.WorkspaceID` in C# and Go, `slack.workspaceId` in Java, `slack.workspaceID` in PHP.